A machine that has never fetched its organization's server-managed settings, or whose last fetch is more than 24 hours old, leaves Claude Code with no cached settings to fall back on when loading fails. The session then goes ahead with no server-managed settings in effect. Claude Code reports this in the remote managed settings warning with the words `no remote policy applied`.